**Q: Where is the roster for MCP groups kept? I assumed Discord roles were the record of who belongs.**

It works the other way around. For Model Context Protocol (MCP) working groups and interest groups, the member lists are stored in the access repository at github.com/modelcontextprotocol/access. That repository drives both GitHub team membership and Discord roles, so those follow from the lists kept there. Each group's Leads, called Facilitators in an interest group, are responsible for keeping the member list and access list in that repository current. To be listed as a Participant in a group, ask one of its Leads.